Whenever a timetable save came back with a wrongly typed argument, a gym's class-scheduling assistant threw away the turn and re-sent the request to Claude Opus 5.6. Its developer had copied the retry used for unparseable JSON.

The two failures differ. With `eager_input_streaming` in the Python SDK, unparseable JSON raises `ValueError` before the `tool_use` block completes, so no ID exists and the request is retried. An input that parsed but failed the app's validation has a usable `block.id`, so the call gets an answer:

```python
args = block.input
if not (isinstance(args, dict) and isinstance(args.get("path"), str)
        and isinstance(args.get("contents"), str)):
    tool_results.append({
        "type": "tool_result",
        "tool_use_id": block.id,
        "is_error": True,
        "content": json.dumps({"INVALID_JSON": json.dumps(args)}),
    })
    continue
```

The tool is skipped, and the error result travels back in the next user message.